It is Aisha's first week as a backend engineer. Claude Code is installed in her terminal, but nobody has told her how the company provides access, and the administrator is in meetings all morning.

How a terminal user authenticates to Claude Code depends on how the organization provisioned access. The most common path is a paid Claude plan, and `/login` is the default for most organizations, so it is the sensible thing to try first. Aisha starts the program:

```
claude
```

At the prompt she types:

```
/login
```

She then approves the request in her browser, completing SSO (single sign-on) if she is prompted for it. The other way to settle the question is to ask the administrator, since some organizations use an Anthropic Console API key, Amazon Bedrock or Google Vertex AI instead.